**Q: Sorry if this is basic, but when people quote the advisor tool's retention and HIPAA status, which kind of API call are they talking about?**

They mean calls to the `/v1/messages` endpoint that use the `advisor` tool. That endpoint is the Messages API, and the advisor tool is the beta feature (tool type `advisor_20260301`) through which an executor model gets strategic guidance from a higher-intelligence advisor model. Two data handling terms cover such requests. First, they are eligible for zero data retention, although restrictions apply to Covered Models, a group that includes Claude Opus 5.6. Second, they are not HIPAA eligible. Both terms are stated for `/v1/messages` with the `advisor` tool.